**Handover memo: leftover uploads in the Claude Files API (TypeScript service)**

The summarizer service uploads reports with `client.files.upload()` from `@anthropic-ai/sdk` (0.119.0 or later, no beta header) and references them in Messages API requests. It never removes them. A file that is neither deleted nor uploaded with an optional expiry persists, so old reports are still stored.

**Newer uploads.** The service now saves `uploaded.id`, the string that the upload call returns. That value is the handle for managing a file afterward. With the ID known, `client.files.retrieveMetadata(fileId)` looks up that one file and gives its `filename` and `size_bytes`.

**Older uploads.** Their IDs were never saved. `client.files.list()` is the call for going through stored files, and its entries expose `filename` and `size_bytes` too. Reading `f.id` next to `f.filename` recovers a missing ID:

```typescript
for await (const f of client.files.list()) {
  if (f.filename === "report.pdf") console.log(f.id, f.size_bytes);
}
```

An ID found this way is the string that `retrieveMetadata`, `download` and `delete` take.

**Removal.** Once a report is no longer needed, one free call removes it:

```typescript
await client.files.delete("file_011CNha8iCJcU1wXNR6q4V8w");
```

**If expiry is added.** `expires_in_seconds` is fixed at upload and can't be changed later. A message that references an expired file fails, and expiry isn't a guaranteed-deletion control.

**Platform limit.** These calls can't move to Amazon Bedrock or Google Vertex AI, because the Files API isn't available there.